An investment analyst distrusts demos that run on made-up data. She clones a tutorial, finds no filings in the folder, and wonders what it is tested on.

The worked example in the knowledge-wiki quickstart (anthropics/claude-quickstarts) is a real, completed take-private deal. It uses public SEC filings fetched live from EDGAR, and the filings themselves are not included in the repository. `fetch_data_room.py` downloads them and converts them to provenance-stamped text.

Two small files stand in for internal documents, and both are marked as synthetic: an analyst note and a vendor CSV in `example_data/`. One of them gives an EBITDA estimate on a different basis from the company's reported figure. That difference lets the analyst watch the knowledge wiki, the markdown reference that the quickstart builds from the documents, keep the two numbers apart.